You may see a Claude Managed Agents (beta) session reported as `running` at a moment when none of a workflow run's threads is doing work, because a run in progress can keep it that way. A single `running` thread gives the same result. If nothing is working and some thread is waiting for your client, the session shows `idle`. These values come from the session's `status` field (`Status` in the C# and Go SDKs), which combines all agent activity.